Porting error handling between Claude API SDKs means renaming the accessor that yields strings like `"authentication_error"`. Logic that classifies failures by error type name carries over, but the spelling depends on the language. A handler written in Python can keep `.type` when rewritten for TypeScript, Ruby or PHP. Rewritten in Go, it must call `.Type()`, and a Java version must call `.errorType()`.